**Why 1000 is too small and "equal to `max_tokens`" is too large**

Two budgets break the rules for extended thinking on older Claude models: 1000 tokens, because the floor is 1024, and a value identical to the request's `max_tokens`, because the budget has to stay below that number. A budget of 8000 under a limit of 16000 satisfies both. These rules concern models earlier than Opus 4.6, Sonnet 4.6 and Fable / Mythos 5/5.1/5.2, which use adaptive thinking instead. In the Messages API body, the budget goes in `budget_tokens` next to `"type": "enabled"`:

```json
"max_tokens": 16000,
"thinking": {"type": "enabled", "budget_tokens": 8000}
```